**Q: I'm new in a small legal department and just got handed both employment and privacy. What do Anthropic's Claude plugins cover in those two areas?**

Anthropic released a separate practice-area plugin for each. The Employment Legal plugin covers hires, terminations, worker classification, leave deadlines and investigations, and it drafts policies with state-specific rules built in. The Privacy Legal plugin reviews DPAs (data processing agreements) against the team's playbook and triages PIAs and DPIAs (privacy impact assessments and data protection impact assessments). It also prepares responses to DSARs (data subject access requests) within statutory timelines, and it flags gaps between written policy and actual practice. The two belong to a set of 12 legal plugins for Claude, each built around a specific role.